**Six OpenTelemetry option names in the Anthropic SDK**

These options, shown with their Python names, decide what Anthropic SDK spans contain and where they are sent:

- `traces.content_mode` includes prompts and responses in spans.
- `traces.max_content_bytes` changes the content limit of each span.
- `conversation_id` links several calls into one conversation.
- `tracer_provider` picks the provider that gets the spans.
- `propagation` can stop trace context and baggage headers; the C# SDK doesn't have it.
- `open_telemetry` can turn spans off for a client.

All of them can be set in code where the language's SDK offers them. Four also have an environment variable, and the two without one are `conversation_id` and `tracer_provider`.